To keep first requests small, an interior lighting planner adds tools only when needed. Its conversations run on threads, and on the fifth turn it needs Claude to be able to pause for a slow daylight simulation, but there is no place to add the tool.

A message thread on the Claude Messages API starts with a create request, and everything afterwards is a continue request. A continue request can't send `tools`, so the wait tool for async tools has to be declared on the create request. For a thread that started without it, replay the conversation in a new create request that declares the wait tool. That replay changes `tools`, so on some models the `thinking` blocks are left out. Declaring the wait tool from the start for any conversation that might need it avoids the replay.